**We send Claude screenshots and PDFs and use tools. With content recording on in the Anthropic SDK's OpenTelemetry tracing, how does each kind of block appear? Do the files get exported?**

File data is never recorded. In `content` mode, the SDK (tracing is in beta) converts Messages API blocks into span parts:

| Messages API block | Part in the span |
|---|---|
| `text` | `{"type": "text", "content": "..."}` |
| `thinking` | `{"type": "reasoning", "content": "..."}` |
| `tool_use`, `server_tool_use`, `mcp_tool_use` | `{"type": "tool_call", "id", "name", "arguments"}` |
| `tool_result`, server tool results | `{"type": "tool_call_response", "id", "response": [...]}` |
| `image`, `document`, anything else | type only, such as `{"type": "anthropic_image"}` |

A thinking block's `signature` field is dropped.